The ThunderPhone connector handles account and setup tasks as well as calls. Through it, Claude can check balance and pricing on the ThunderPhone voice AI platform, manage webhooks and integrations, and search the ThunderPhone docs. Related tools in the connector include `get_billing_summary`, `create_webhook_endpoint`, `create_integration` and `create_mcp_server`.